Phase B of Task 5 (Report Assembly) in Anthropic's initiating-coverage skill is the stage that copies Task 1 company research into the DOCX report and inserts charts. Its expected result is that pages 6-17 are complete. That amounts to about 12 pages containing 6-8K words, with 8-12 charts embedded. The skill is part of the equity-research vertical plugin in the `anthropics/financial-services` repository.